**When a revealed tunnel token stays the same**

Asking the Claude API twice for a tunnel's connector token, the credential used to run that tunnel, gives an identical value both times as long as no rotation happened in between. Rotation of the token ends that run of identical answers. This is how Reveal Tunnel Token behaves, the Tunnels API endpoint at `POST /v1/tunnels/{tunnel_id}/reveal_token`. Its research preview status means the header `anthropic-beta: mcp-tunnels-2026-06-22` is required and changes may come with no deprecation period.